Two teams contributing to the Model Context Protocol (MCP) disagree about a feature that touches both of their areas. After weeks of back-and-forth, one lead proposes settling it with an informal poll in chat.

SEP-2148, the MCP Contributor Ladder (a Final process proposal created 2026-01-15), already assigns this kind of call. Core Maintainers, the project's technical leadership, have final technical decision authority for contested or cross-cutting issues, so the dispute belongs with them.

Their other duties suggest how they will weigh it. Core Maintainers are stewards of the project's vision and design principles, and they must ensure restraint and sustainability in how the protocol evolves. They are also responsible for governance and policy decisions, external representation of MCP, and succession planning and community health, and they participate in Core Maintainer meetings and Core Maintainer meetups.